Marek starts a multi-hour data cleanup on a remote server from Claude Desktop, closes his laptop for a train ride, and comes back to an authentication error.

In an SSH remote session, the Claude Code engine runs on the host and keeps working through a disconnect. A turn (Claude's work until it finishes responding) makes model requests only as long as the provider or gateway accepts the credential that the engine already holds. Once it is refused, the turn fails with an authentication error.

For a turn that may outlast the credential, Marek should keep the device awake and connected. Claude Desktop then renews an expired credential when the provider or gateway answers with HTTP 401, or, on Amazon Bedrock, with its expired-token 403. Renewal has setup requirements, such as an identity provider that issues a refresh token.